**I tried `from anthropic import EnvironmentWorker` for my self-hosted Claude Managed Agents setup. What's the proper import, and how do I start an always-on worker in Python?**

The class lives in `anthropic.lib.environments`. Read the environment key and ID from environment variables, open an `AsyncAnthropic` client authenticated with the key, and run the worker as an asyncio task:

```python
import asyncio
import os
from anthropic import AsyncAnthropic
from anthropic.lib.environments import EnvironmentWorker


async def main() -> None:
    environment_key = os.environ["ANTHROPIC_ENVIRONMENT_KEY"]
    environment_id = os.environ["ANTHROPIC_ENVIRONMENT_ID"]
    async with AsyncAnthropic(auth_token=environment_key) as client:
        worker = EnvironmentWorker(
            client,
            environment_id=environment_id,
            environment_key=environment_key,
            workdir="/workspace",
        )
        task = asyncio.create_task(worker.run())
        await task


asyncio.run(main())
```

`worker.run()` loops until cancelled. For shutdown, add `SIGINT` and `SIGTERM` handlers that call `task.cancel`. Cancelling, unlike killing the process, lets the worker stop its in-flight work item and upload changed memory files.